**Q: I'm getting 3711 when starting a meeting from our web app. I assume it's because the same host still has another meeting running?**

That reading is right. In the Zoom Meeting SDK for Web, `3711` is CANT_HOST_CONCURRENT, described as "Can't host multiple meetings", and the fix is to end the other meeting first. The description comes from the error-code reference in the Zoom plugin, a Claude plugin in Anthropic's knowledge-work-plugins repository.

The same reference lists other host errors. Code `3625` HOST_INACTIVE means the meeting host is inactive, so contact the host to activate their account. Codes `3702` and `3709` both carry the name HOST_NOT_FOUND, meaning the host does not exist, and for either one you should verify the host account.